A student teacher placed in first grade has two standards to teach this week, one with a code starting RF and one starting RL. He is unsure whether both call for the same kind of lesson.

They do not, according to the `k12-lesson-plan-creation` skill in Claude for Teachers. For K–2 English language arts, Claude is told to determine the lesson type from the target standard:

- **RF standards** (Foundational Skills) lead to Lesson Type A: Phonics/Decoding.
- **RL/RI standards** (Reading Literature / Informational) lead to Lesson Type B: Comprehension via Read-Aloud.

His RF standard thus gets a phonics lesson and his RL standard a read-aloud comprehension lesson. Both types share a brief phonics review warm-up, and they differ in primary focus. If the standard doesn't clarify the type, lesson type is one of the things Claude asks about.